**I read that Claude Code started putting API keys in the Keychain. That change covered every operating system, right?**

No, it was a Mac-only change. In Claude Code 0.2.30, released April 2, 2025, API keys began being stored in the macOS Keychain, the credential store built into macOS. The release marked the change as applying to Mac only, so you shouldn't read it as a description of how keys were stored on any other platform.

If you were using Claude Code on a Mac, 0.2.30 was the version that moved API key storage into the Keychain. That release's other addition was an ANSI color theme for better terminal compatibility.